The Claude Code native install for macOS, Linux, and WSL is a single command run in a terminal:

```bash
curl -fsSL https://claude.ai/install.sh | bash
```

While it downloads Claude Code, the command shows no progress. Once the installer has finished, opening a new terminal window and running `claude --version` checks the result, and a working installation prints a version number.